**Running Claude Code on issues, fork pull requests or external comments**

Issues, pull requests from forks and external comments count as untrusted input. A workflow that handles them should not use the Claude Code Base Action (anthropics/claude-code-base-action), which enforces no trust boundaries of its own. The supported path for such workflows is an action that offers actor permission checks and that restores project configuration from the base ref in PR contexts. That action is `anthropics/claude-code-action`.